**The "Old patterns" section in Agent Skills**

An "Old patterns" section is where an Agent Skill on Claude Platform keeps details of deprecated approaches. The present approach goes under a "Current method" heading, so history stays available without cluttering the main content. The endpoints below are illustrative placeholders:

```markdown
## Current method

Use the v2 API endpoint: `api.example.com/v2/messages`

## Old patterns

<details>
<summary>Legacy v1 API (deprecated 2025-08)</summary>

The v1 API used: `api.example.com/v1/messages`

This endpoint is no longer supported.
</details>
```